**Question:** The Vendr plugin in the Claude marketplace has three tools, and one of them covers negotiation, right?

**Answer:** Yes on both counts. The Claude marketplace listing for Vendr Software Pricing Tools, a plugin offering Vendr software pricing insights, names exactly three Model Context Protocol (MCP) tools:

- `searchCompaniesAndProducts`
- `getCustomPriceEstimate`
- `getNegotiationInsights`

The negotiation tool you have in mind is `getNegotiationInsights`. The other two on the list are `searchCompaniesAndProducts` and `getCustomPriceEstimate`. In its short description, the Vendr Software Pricing Tools listing says the plugin lets users get price estimates, company information and product catalog data.